**Getting both the context text and the token usage from one call**

An ingestion pipeline that tracks prompt caching needs each Claude call to yield the generated context and the token counts. In the Claude Cookbook contextual retrieval tutorial from September 13, 2024, the Python call is limited to 1000 output tokens (`max_tokens=1000`), runs at `temperature=0.0`, and sends `extra_headers={"anthropic-beta": "prompt-caching-2024-07-31"}`, a beta header in that 2024 code. The pair `response.content[0].text` and `response.usage` comes back from the `situate_context` method of the `ContextualVectorDB` class, which wraps `messages.create`.

```python
contextualized_text, usage = self.situate_context(doc["content"], chunk["content"])
```